**The four queue statistics of a self-hosted Managed Agents environment**

Work for a self-hosted environment in Claude Managed Agents (beta) passes through stages: an item waits in the queue, a worker claims it, and the worker acknowledges it before processing begins. The statistics endpoint, `GET /v1/environments/{environment_id}/work/stats`, returns four fields that describe these stages and the workers behind them.

`depth` covers the first stage. It counts items still waiting for a claim. A team scales its worker fleet on this number or raises a backlog alert from it.

`pending` covers the gap between claim and acknowledgment. Because the worker helpers acknowledge an item before they process it, the count sits near zero when things are healthy. A non-zero value that persists points to a worker that stalled after claiming and before acknowledging, and that sustained condition is the one to alert on.

`oldest_queued_at` spans both stages. It is the timestamp of the oldest item that remains in the queue, whether unclaimed or claimed without acknowledgment, and it shows how long that item has waited. With no such item, the JSON value is `null`. The SDKs express the absence in their own ways: `None` in Python and Rust, `nil` in Ruby, `Optional.empty()` in Java, and an empty string `""` in Go.

`workers_polling` describes workers, not items. It is the number that polled in the past 30 seconds, and it serves liveness alerts.

Field names vary by language. Go and C# use `Depth`, `Pending`, `OldestQueuedAt` and `WorkersPolling`, while Java and PHP use `oldestQueuedAt` and `workersPolling`.